The Claude Code GitHub Action (anthropics/claude-code-action) can be triggered only by users who have write permissions to the repository. Its FAQ describes this as a security feature to prevent unauthorized use. When Claude replies that someone doesn't have permission to trigger it, the thing to check is the commenter's access level: the person who wrote the comment needs at least write access to the repository.